**`repo/<name>` and `org/<name>` for a shared classifier**

`repo/<name>` and `org/<name>` are two ways to reference the same custom classifier in Claude Approvals. When organization rules use a custom classifier, it is saved in `claude-config`, the config repository that holds the organization policy. The organization policy can reference it as `repo/<name>`. Policy files in the organization's other repositories reference it as `org/<name>`.